Customer data is never used to train models, according to the investment intelligence platform Omega Point, whose connector lets Claude analyze the portfolios of hedge funds, asset managers and allocators. The company also reports holding SOC 2 Type II certification. Omega Point itself is the author of both assurances, which accompany the Omega Point connector on the Claude marketplace.